"We only pass traffic along, so customer tracking is for app makers," says a product manager at a regional telecom. The company bundles Claude API access into its business packages, and its buyers range from a self-employed electrician to a chain of hardware stores.

Claude Platform user profiles are meant for this company too. They are for anyone who offers Claude in a product or service to people outside their own company, and that includes gateways, routers and resellers. A user profile lets Anthropic distinguish one end customer's requests from the telecom's own and from other customers', which matters because all of them arrive under the telecom's organization.

An end customer can be a person or a company, so the electrician and the hardware chain both qualify. The telecom creates a profile once for each with `POST /v1/user_profiles` and sends that profile's ID on every request for that customer.